**Which part of Zoom's React Native Video SDK covers chat, recording and audio**

Chat and the command channel, recording, live streaming and live transcription all fall within a single area of the Zoom Video SDK for React Native, according to the module map in the `video-sdk` skill of the partner-built Zoom plugin for Claude. That same area also takes in session/user, audio/video/share, and phone/CRC/annotation/subsession functionality. The map, published in the anthropics/knowledge-work-plugins GitHub repository, arranges these features as five list entries and files them under the heading "Helpers", apart from the core wrapper and from the types and enums.